**Worked Example: Mapping a Streamed Webinar App to Zoom Classic Scopes**

A developer is building an app that runs her own Zoom webinars from setup to follow-up. She matches each task to a classic OAuth scope, a named permission with a list of associated APIs, using the reference in the oauth skill of the partner-built Zoom plugin (Anthropic's knowledge-work-plugins repository).

**Setup.** The app calls Create a webinar, Create webinar's invite links and, for reuse, Create a webinar template. All three fall under `webinar:write`, which also lists Update a webinar and Delete a webinar if plans change.

**People.** To load an attendee list she uses Perform batch registration, then Add a webinar registrant, Update registrant's status or Delete a webinar registrant for individual cases. Update registration questions adjusts the form. Speakers are handled by Add panelists, Remove a panelist and Remove all panelists. The same write scope covers these eight APIs.

**The broadcast.** Update a live stream, Update live stream status, Update webinar status and Delete a live webinar message are again under `webinar:write`. Get a webinar's join token for live streaming is not in that list; it is the one API of `webinar_token:read:live_streaming`.

**Follow-up.** Her report draws on List past webinar instances, List webinar participants, Get webinar absentees, List past webinar poll results and List Q&As of a past webinar, which belong to `webinar:read`.

Her resulting scope list:

```
webinar:write
webinar:read
webinar_token:read:live_streaming
```

The admin counterparts `webinar:write:admin`, `webinar:read:admin` and `webinar_token:read:admin:live_streaming` list the same APIs as these three.